Reviews of Farid's note-taking app for iPhone mention that the assistant "won't connect." He can see in his own analytics that devices try to get credentials, yet he can't tell how many are turned away or why.

The Claude Compliance API reports the result. When an attested mobile device attempts to exchange an Apple App Attest assertion for Anthropic API credentials, the activity feed logs `platform_app_attest_authentication`:

```
GET /v1/compliance/activities?activity_types[]=platform_app_attest_authentication
```

The activity's `status` object describes the token exchange. Its `outcome` string says whether the exchange succeeded or was denied, and `reason` is a short reason code for an exchange that did not succeed. Farid counts activities by `outcome` and groups the failures by `reason`. His script checks for missing values first, because `status` is optional and may be null, and the same holds for `reason`.